**Q: What exactly gets measured in a growth-pulse report from Anthropic's Small Business plugin, and what if some data is missing?**

Claude computes five views and assigns each a status using cutoffs in `reference/thresholds.md`:

1. **Channel trend:** revenue by channel versus last period, and versus the same period last year where available.
2. **Funnel conversion:** leads in, qualified, opportunities and won, with the conversion rate between steps and the biggest drop-off.
3. **Campaign return:** spend versus attributed revenue per campaign, and cost per lead.
4. **Product performance:** top three and bottom three by revenue and by growth rate.
5. **Customer sentiment:** recent review scores, review themes, disputes and churn signals.

A view with no data is marked "n/a" and named in the appendix, so it never silently vanishes.